**Q: Besides the source itself, what can I attach to a document block? I'd like to label it and turn on citations.**

A `document` content block in the Claude Messages API accepts four optional fields. `title` is a string of 1 to 500 characters. `context` is a string of at least 1 character. `citations` is an object with an optional `enabled` boolean, so it isn't a bare `true`. `cache_control` creates a cache control breakpoint at the block.

```json
{
  "type": "document",
  "source": {"type": "url", "url": "https://example.com/manual.pdf"},
  "title": "Printer manual",
  "context": "Setup guide for the office printer",
  "citations": {"enabled": true},
  "cache_control": {"type": "ephemeral"}
}
```

An empty string is too short for either `title` or `context`. If you have nothing to put there, omit the field or send `null`.